A developer building a recipe-research agent wants her own function for searching a cooking index, calls it `web_search`, and gets a 400 error. She tries `mcp__recipes` next and gets the same status. Both failures come from the naming rules for custom tools in Claude Managed Agents, the tools that your application executes itself.

A custom tool's name can't start with `mcp__` or `ant__`, and it can't match the name of a built-in agent tool. The built-in tools in `agent_toolset_20260401` are `bash`, `read`, `write`, `edit`, `glob`, `grep`, `web_fetch` and `web_search`. Any name that breaks these rules returns a 400. Her first attempt collided with a built-in tool and her second used a forbidden prefix. Setting `"name": "search_recipes"` on the custom tool avoids both.